Passing `email` to `client.organization.users.list` in the Anthropic Python SDK narrows the Admin API's member list, `GET /v1/organizations/users`, to a specific member of a Claude Enterprise organization. Matching is case-insensitive and tolerates common variants of one address. For example, `jane+hiring@example.com` matches `jane@example.com`. The request needs the `read:members` scope.

```python
import anthropic

client = anthropic.Anthropic()

users = client.organization.users.list(email="jane@example.com")

for user in users:
    print(f"{user.id}: {user.email} ({user.role})")
```